**How Claude reads background task output in Claude Code**

On current versions of Claude Code, Claude gets a background task's output by opening the task's output file with `Read`. Up to and including v2.1.276, a tool called `TaskOutput` delivered that output inline, and a setting determined how many characters Claude received through it. Version v2.1.277 removed both the tool and the setting. The obsolete key is `taskOutputMaxChars`; if it still sits in one of your settings files, current versions do nothing with it.